**`next_page` and `page` on List Files (Claude API)**

`next_page` is a field in the response of the Claude API's List Files endpoint, `GET /v1/files`. It holds an opaque cursor, a string prefixed `page_`, that points to the following page of results. Supplying that string as the optional `page` query parameter fetches that page. When no more results remain, `next_page` is null. The `page` parameter is mutually exclusive with `ids[]`. Below, `$NEXT_PAGE` holds the cursor from the prior response:

```bash
curl "https://api.anthropic.com/v1/files?page=$NEXT_PAGE" \
    -H 'anthropic-version: 2026-10-21' \
    -H "Authorization: Bearer $ANTHROPIC_API_KEY"
```